**Defensive design for Zoom Contact Center integrations**

"Defensive Design" is a set of three recommendations in the Contact Center versioning reference of the partner-built Zoom plugin, published in Anthropic's knowledge-work-plugins GitHub repository. Methods and events should be feature-detected, meaning checked for availability, before they are called. Adapters should be kept between the application's domain model and the SDK payloads. Assumptions about optional fields should not be hard-coded.